**Q: A coworker typed `/commit-push-pr` in Claude Code. That comes from the commit-commands plugin, doesn't it?**

Yes. commit-commands is an official Claude Code plugin for Git workflows, and it provides the `/commit` and `/commit-push-pr` commands. The plugins reference of the claude-automation-recommender skill, which ships in the claude-code-setup plugin in anthropics/claude-plugins-official, places it in the Git & Workflow group next to hookify. That skill analyzes a codebase and suggests automations, and its quick reference matches the signal "Git commits" to commit-commands. To get the same commands your coworker has, install the plugin:

```bash
/plugin install commit-commands
```